One long list mixes prompt versions and individual test inputs on the page a developer threw together for a library cataloguing tool. The tool runs on the Claude API and was tuned by hillclimbing, where each round produces a variant that is scored on the eval cases. Readers cannot tell where to start.

Claude Platform's hillclimb workflow gives an extra results page, a static HTML page built beyond `report.html`, a fixed order: variants, then cases. The first table has one row per variant, with its one-line change and scores, and the best marked. The second table has one row per eval case, with every variant's score side by side. The cataloguing page therefore splits into two tables, opening with the comparison between versions and following with the book-by-book detail. A chart is optional.